An intern writing her first script to pull agency usage numbers hits four different 400 errors in one afternoon. Each one from the Claude for Government Analytics API has its own fix.

- `The analytics API is not enabled for this organization.`: the API is off by default, so the **Analytics API** setting under **Settings > Config** must be turned on. If it's marked **Locked by your tenant**, only a tenant administrator can change it.
- `beta_header_required`: send `anthropic-beta: analytics-usage-cost-2026-08-24`, required while the API is in beta.
- `Extra inputs are not permitted`: check the parameter's name, including its `[]`, as in `group_by[]`.
- `must be an RFC 3339 timestamp with a UTC offset`: use the form `2026-10-01T00:00:00Z`. In a hand-built URL, write a `+` in an offset as `%2B`.